`end_turn` and `retries_exhausted` are two values of `stop_reason.type` on the `session.status_idle` event in Claude Managed Agents, and both mean that the client should leave its stream loop. They differ in outcome. With `end_turn`, the agent completed normally. With `retries_exhausted`, the session hit a terminal failure, and the client calls `sessions.retrieve()` after breaking out of the loop to check the error state.